After receiving a dashboard, a junior web developer is asked to add a notes panel that looks like it belongs beside the existing boxes. The dashboard follows the build-dashboard skill (`/build-dashboard`) of Anthropic's Data Analyst plugin, published in anthropics/knowledge-work-plugins. Its CSS sets two shared spacing variables, `--gap: 16px` and `--radius: 8px`, and gives KPI cards, chart containers and the table section one card style. Here it is on a chart container:

```css
.chart-container {
    background: var(--bg-card);
    border-radius: var(--radius);
    padding: 20px 24px;
    box-shadow: 0 1px 3px rgba(0, 0, 0, 0.08);
}
```

Since `--bg-card` is #ffffff, the background is white. The `.kpi-card` and `.table-section` rules contain the same four declarations, so repeating them makes his panel match.